Telescope observation notes are tidied up by Claude in an astronomy club's Rust tool, whose author has started writing one match arm per status number. Two outcomes are all the tool needs: flag the note for review on a 4xx, and requeue it on a 5xx. The Claude API's Rust SDK matches whole ranges with guards on `CallError::Api(error)`, the variant for an error response:

```rust
match err { // err is a CallError
    CallError::Api(error) if error.kind() == ApiErrorKind::RateLimit => { /* 429 */ }
    CallError::Api(error) if error.is_client_error() => { /* other 4xx */ }
    CallError::Api(error) if error.is_server_error() => { /* 500, 504, 529, ... */ }
    _ => { /* timeout, connection failure, ... */ }
}
```

`is_client_error()` matches every 4xx, and `is_server_error()` matches every 5xx, such as 500, 504, and 529. The first matching arm wins, so the 429 arm leads. For a status with no `ApiErrorKind` variant, compare `error.status()` directly.